**Where to start with the Claude Code ROI Measurement Guide**

A newcomer who wants to begin measuring the return on investment (ROI) of Claude Code with the anthropics/claude-code-monitoring-guide repository is told to read the complete guide first. According to the README, it provides "detailed setup instructions, real-world examples, and actionable insights for your organization." The file in question, listed in the repository's contents as the complete implementation guide, is `claude_code_roi_full.md`.